**`ANTHROPIC_API_KEY` in the multi-document agents recipe**

`ANTHROPIC_API_KEY` is the environment variable that carries the Claude API key in the Claude Cookbook recipe "Multi-document agents", published March 2, 2024. The Python notebook sets it through `os.environ` before it creates the LlamaIndex LLM object:

```python
import os

os.environ["ANTHROPIC_API_KEY"] = "YOUR Claude API KEY"
```

The string on the right is a placeholder, and the person running the notebook replaces it with their own Claude API key.